**Decision guide: Canva design generation in canva-creator**

The canva-creator skill from Anthropic's small-business plugin generates several candidate designs for each social row of a campaign calendar. Its rules settle the common situations as follows.

**The owner is on Canva Pro or Teams and needs a template.** Confirm the choice with the owner. The skill never auto-selects a template for these users.

**The template has many image slots.** Complete the slot-by-slot inventory, which lists each slot and the asset that fills it. It is never skipped, because a multi-slot template renders placeholder landscapes when any slot is empty.

**Several rows are waiting.** Work on one row at a time. Candidates inside a row fire in parallel, but rows run in sequence with a 30-second gap between them. This pacing is the quota protection.

**Canva returns a second quota error.** Pause and ask the owner how to proceed. Looping on retries is not allowed.

**One candidate fails.** Retry that candidate alone and leave the rest of the row untouched.

**A job reports success.** Export the design to a permanent PNG before showing it, since job success does not prove that the design rendered correctly.

**A preview is needed in a message.** Do not embed a `design.canva.ai` URL; those links expire.

**The owner dislikes a candidate.** Regenerate only that one. Checkpoint 2, which closes design generation, is satisfied when the owner has chosen one design for every calendar row.